Used-car listings arrive at a dealership group's website as free text, and Claude turns each one into a record with make, mileage, and price. The developer has wrapped the call in a repair step that patches missing braces and retries whenever a field comes back under the wrong name.

Structured outputs on the Claude API addressed that kind of patching by guaranteeing that Claude's responses conform to a schema. The feature launched in beta on November 14, 2025, for two models: Claude Sonnet 4.5 and Claude Opus 4.1. A request enabled it with this beta header:

```
structured-outputs-2025-11-13
```

The header and the two-model list describe the launch. On January 29, 2026, structured outputs left beta on the Claude API for Claude Sonnet 4.5, Claude Opus 4.5, and Claude Haiku 4.5, with no beta header required, while remaining in beta on Amazon Bedrock and Microsoft Foundry.